On Monday morning, a developer's Ruby prototype for drafting real-estate listings answers every Claude API call with a 401. It worked on Friday using his `ant auth login` sign-in from the `ant` command-line tool, and `ant auth status` now shows an `expires` time in the past. He is about to create an API key and rewire the client around it.

That change is unnecessary, because the sign-in is still good. The `anthropic` Ruby gem, through at least version 2.22.0, reads the sign-in without ever renewing it. The `ant` tool can do the renewal:

```bash
ant models list
```

After this command succeeds, the prototype can keep its argument-free `Anthropic::Client.new`. Should `ant models list` itself fail, the remedy is a fresh sign-in with `ant auth login`.